**Microsoft Foundry through a gateway that supplies its own Authorization header**

*Q: We reach Microsoft Foundry via a gateway that injects the `Authorization` header. I set `CLAUDE_CODE_SKIP_FOUNDRY_AUTH`, but it seems to have no effect. I still have `ANTHROPIC_FOUNDRY_API_KEY` exported, if that matters.*

A: It matters. Claude Code ignores `CLAUDE_CODE_SKIP_FOUNDRY_AUTH` whenever `ANTHROPIC_FOUNDRY_API_KEY` or `ANTHROPIC_FOUNDRY_AUTH_TOKEN` is set. Remove both before launching:

```bash
unset ANTHROPIC_FOUNDRY_API_KEY ANTHROPIC_FOUNDRY_AUTH_TOKEN
```

You did pick the right variable: it skips Azure authentication for Microsoft Foundry when a proxy or gateway injects its own `Authorization` header. Once it applies, Claude Code sends requests with no Azure credential and preserves any `Authorization` header you supply, for example through `ANTHROPIC_CUSTOM_HEADERS`.